`stop_reason`, `usage` and `model` are the values an eval report for a Claude app depends on for two jobs: deriving cost and flagging truncation. The eval runner, which is the script that runs the app against each test input, must record all three for every case. When they are absent from the recorded results, the report can do neither job.